Getting stuck is common when installing an SDK or comparing Claude models for the first time, and a developer in that position has two places to ask. One is Anthropic's support team, found at https://support.claude.com/. The other is Anthropic's Discord community, found at https://www.anthropic.com/discord. Users of Claude who are not developers can take their questions to the same two channels.